Fast mode on Claude Platform, the setting `speed: "fast"` that delivers up to 2.5x higher output tokens per second, is billed as a multiplier on a model's standard rates. The multiplier spans the full context window. Requests with more than 200k input tokens are included, so a short question and a prompt far past the 200k mark both fall under the same fast mode pricing rule.